A release engineer named Tomas moved the shared folder that lists his company's internal Claude Code plugins. Now scoring the formatter plugin by name fails with "cannot be evaluated where sessions load it", and he needs a result today.

That message comes from `claude plugin eval` (Claude Code v2.1.269 or later) when the named plugin was installed from a marketplace added from a local path and no session could currently load it from there. Tomas has two ways forward.

To repair the marketplace, he runs this in his shell and fixes what the error message names, for example by restoring the marketplace directory or putting the plugin's entry back in its catalog:

```bash
claude plugin marketplace list
```

To skip the marketplace and evaluate the plugin's source, he passes its directory as the target instead of its name:

```bash
claude plugin eval ./plugins/formatter
```